**Q: What's the story behind the Ship Your First Managed Agent exercise? What problem is the agent supposed to solve?**

The scenario in this Anthropic workshop is a fictional on-call night at an e-commerce stack. It is 2am, and three pages (on-call alerts) fire inside half an hour: inventory is slow, checkout is slower, and cart is throwing errors. That leaves three services, one on-call engineer, and in the workshop's words "no idea yet whether this is one problem or three." The participant builds a team of agents on Claude Managed Agents that works out the answer and hands over the postmortem, the written account of the incident.